A consultant helping a logistics firm automate its Claude Desktop setup keeps seeing his upload fail with no explanation. He has been deleting blocks of JSON one at a time to find the culprit.

The Admin API already tells him. When a write of the Enterprise Admin Console configuration is refused with `400`, the error message names the field and the rule, as in `config.inference.baseUrl: must not embed credentials in the URL`. His command used curl's `--fail`, which discards that message. With curl 7.76 or later, `--fail-with-body` keeps it:

```bash
curl -sS --fail-with-body -X POST https://api.anthropic.com/v1/organizations/desktop_config \
  -H "x-api-key: $ANTHROPIC_ADMIN_KEY" \
  -H "anthropic-version: 2023-06-01" \
  -H "content-type: application/json" \
  -d @update.json
```

He reads the dotted path in the message, fixes that field in `update.json`, and resends. The refused attempts stored nothing.